Expect more billed input on the request that follows a tool call than on the one before it. The follow-up to the Claude Messages API is charged for four things: the tool's definition, the user's question, Claude's call and the returned result. A `get_weather` example with `claude-opus-5-6` rose from 610 to 720 tokens, visible in the `input_tokens` field of `usage`.